If you pass credentials in code when building a Claude API client, no environment variable or profile displaces them. Pass none, and a value in `ANTHROPIC_API_KEY` or `ANTHROPIC_AUTH_TOKEN` is taken next, ahead of an explicit `ANTHROPIC_PROFILE`, the Workload Identity Federation environment variables and the implicit active profile. The Anthropic SDK stops at the first source that produces a credential. This five-tier order is its credential precedence.